In TypeScript, `shown` prepares a URL or call input for a human reviewer in the example `confirm` callable of Anthropic's beta browser toolset:

```typescript
const shown = (value: unknown): string =>
  JSON.stringify(value, null, 2).replace(
    /[^\n\x20-\x7e]/g,
    (match) => `\\u${match.charCodeAt(0).toString(16).padStart(4, "0")}`
  );
```

It works in two steps. `JSON.stringify(value, null, 2)` serializes the value, then `replace` rewrites each character that is not a newline or printable ASCII as a `\u` escape with four hex digits. The escaping matters because URLs and inputs can hold text from the page.